**One colleague's session froze on a safety check message, but my task showed the same text and kept going. Is hers broken?**

Both are behaving as designed. In Claude Desktop on an LLM gateway, Claude Code's built-in safety check can take over Auto mode review from the model provider until that check ends for all organizations on February 16, 2027. How the switch appears depends on where the work runs.

A Code session on the device gets a card titled **Auto mode switched to its built-in safety check for this session**, and the turn pauses until she selects **Continue**. A task, a scheduled task in Code, and a Code session on an SSH host display those words as a notice, and the turn proceeds without waiting.